**When server-delivered Claude Code policy isn't strict enough**

An organization that needs firmer guarantees than a client-side control can give, and whose devices are enrolled in mobile device management (MDM), has an alternative to server-managed settings, which Claude Code fetches from Anthropic's servers. Policy can be placed on the devices themselves, where the operating system can shield the file from user edits. This approach is called endpoint-managed settings. Keep the server-managed configuration too if developers use Anthropic-hosted cloud sessions, which endpoint policy doesn't cover.